**We haven't hooked up our ERP or Microsoft 365 yet. Can we still use the nonconformance skill, and what does it read once things are connected?**

You can use it now. The ncr-writeup skill in Anthropic's Claude for Manufacturing plugin requires no connector and runs on pasted findings, inspection exports and uploaded drawings. Otherwise it draws on three places. The consolidated dataset, a workbook from `data-consolidate`, supplies work orders, lots and on-hand inventory, and its `inventory` tab has one row per part per location. The ERP, either Oracle NetSuite or Infor M3, supplies shipments, which the workbook never carries. Microsoft 365 supplies drawings, specs and the quality document library.